An automation consultant wrote a hook that swaps in his own standard plan after Claude Code finishes planning. He uses it with tasks that run on a schedule in the cloud. Since an update, those scheduled runs no longer pick up his substituted plan.

His script is a `PostToolUse` hook kept in his own settings, and it acts on the result of the `ExitPlanMode` tool, which carries the plan. Claude Code 2.1.323 changed cloud scheduled tasks so that a `PostToolUse` hook from the user's own settings can no longer replace the plan in `ExitPlanMode`'s result.

The behavior he sees is therefore the listed change, and debugging the hook's code will not restore the swap. The changelog entry is specific: it names cloud scheduled tasks, hooks from the user's own settings, and replacement of the plan.